**Q: How do I get from nf-core/rnaseq output to a treatment-versus-control comparison in R?**

The nextflow-development skill in Anthropic's Bio-Research plugin gives this DESeq2 pattern for nf-core/rnaseq 3.22.2 output:

```r
library(DESeq2)
counts <- read.delim("salmon.merged.gene_counts.tsv", row.names=1)
coldata <- data.frame(
    condition = factor(c("control", "control", "treatment", "treatment"))
)
dds <- DESeqDataSetFromMatrix(
    countData = round(counts),
    colData = coldata,
    design = ~ condition
)
dds <- DESeq(dds)
res <- results(dds, contrast = c("condition", "treatment", "control"))
```

The code reads the raw gene counts with the first column as row names, then builds `coldata` with a `condition` factor of two controls and two treatments. Counts pass through `round()` on their way into `DESeqDataSetFromMatrix`, whose design is `~ condition`. After `DESeq(dds)` runs, `results` extracts the contrast of treatment against control.